**Breaking a back-and-forth between two local sessions**

To halt two Claude Code sessions on one machine that keep messaging each other, act on just one of them. Either end that session or stop it from receiving messages. Incoming messages are turned off with this setting:

```json
{
  "crossSessionInbound": "refuse"
}
```

A `refuse` in `.claude/settings.local.json` applies over every other source, while one in `.claude/settings.json` or user settings can be overridden, for example by the `--settings` flag. If the session to end runs in the background, attach to it and run `/stop`. Both routes stop a slow loop in cross-session messaging.